**`syncClaudeAiPlugins`**

`syncClaudeAiPlugins` is a key in Claude Code managed settings. Setting it to `false` stops the sync of plugins into the Claude Code command line and into the Code tab of Claude Desktop:

```json
{ "syncClaudeAiPlugins": false }
```

Plugins stay on in claude.ai and Cowork. This makes the key a narrower alternative to the switch under Policy in Organization settings, which turns plugins and skills off for an entire Claude Team or Enterprise organization.